# Questions About Mixed Leaf Versions in One Transparency Log

These answers cover the transparency log for Access Transparency, which is in beta. A leaf is the log's record of one event, and a leaf version, named by the entry's first byte, fixes which event fields it holds.

**Can my organization's log contain both `0x01` and `0x02` leaves?**
Yes. A written leaf is permanent, and so is its version. After the log begins writing a version, all new leaves use it until the next version begins, including leaves for events that have none of its optional fields.

**Where can I look up a leaf's version?**
Only in the leaf's own bytes, which an entry bundle (a run of consecutive leaf entries) contains. Neither the Activity Feed nor the proof endpoints report it.

**How do I verify an event without knowing it?**
List the optional fields that the served event has as strings. Rebuild the entry under each version whose fields include all of them, and under no other. An event with no such field is rebuilt under every version. It verifies when its inclusion proof matches any one of the resulting leaf hashes.

**Does trying several versions let an altered optional field through?**
Not on a verifier that rebuilds a version containing that field. Removing, adding or changing an optional field in the served event makes verification fail there, regardless of which leaf the log holds.

**What if an entry starts with a byte my code does not know?**
Reject it. A verifier reading entries also rejects a leaf whose `type` is neither `anthropic_access` nor `cmek_preserve`.

**Will a rule change alter hashes of older leaves?**
No. New fields, new event types and rule changes arrive under a new version byte, and existing leaves are never hashed again.